Before Claude can read a GitHub pull request and comment on its bugs, it needs a route into the repository. For Code Review, Claude's pull request reviewer on Team and Enterprise plans, that route is the Claude GitHub App. Someone with the Owner or Claude Ship admin role in the Claude organization installs it during setup, and reviews use it for repository access from then on.